**Q: Is there a dry run that shows whether my hand-built conversation history will trip Claude Fable 5.2, before real users hit errors?**

Yes, and any code that constructs the `messages` array itself should run it. On Claude Fable 5.2, a `thinking` block is valid only against the `system` prompt, `tools` and messages that preceded it. By default, sending a block back after any of those changed returns a 400 error.

The test has four steps:

1. Run a session against `claude-fable-5-2` with the `thinking-binding-controls-2026-08-01` beta header.
2. Set `prefix_mismatch_behavior: "drop_block"`, so that affected blocks are dropped and the session continues.
3. Log `input_transformations`.
4. Fix the history edit behind every `prefix_binding_mismatch` entry.

You can skip this if Claude Code, claude.ai, Claude Managed Agents or the Claude Agent SDK manages your history.